**Fact sheet: where cache diagnostics runs and what it keeps**

Cache diagnostics helps developers find the cause of an unexpected prompt cache miss by comparing one request with the one before it.

**Platforms.** The feature is stable on the Claude API and on Claude Models on Google Cloud (Anthropic managed).

**Models.**

| Family | Supported model IDs |
| --- | --- |
| Fable | `claude-fable-5-2`, `claude-fable-5-1`, `claude-fable-5` |
| Mythos | `claude-mythos-5-2`, `claude-mythos-5-1`, `claude-mythos-5`, `claude-mythos-preview` |
| Opus | `claude-opus-5-6`, `claude-opus-5-5`, `claude-opus-5`, `claude-opus-4-8`, `claude-opus-4-7`, `claude-opus-4-6`, `claude-opus-4-5-20251101` |
| Sonnet | `claude-sonnet-5-6`, `claude-sonnet-5-5`, `claude-sonnet-5`, `claude-sonnet-4-6` |
| Haiku | `claude-haiku-5-5`, `claude-haiku-4-5-20251001` |

**When anything is stored.** Storage depends on the request. If it contains the `diagnostics` object, the API saves a lightweight fingerprint of it. If the object is missing, the API saves no fingerprint, and a later request cannot be compared against that one. For this reason the object belongs on each turn of a conversation, the opening turn included.

**What is stored.** A fingerprint holds cryptographic hashes and token-count estimates. It never holds raw prompt content, and neither your prompts nor Claude's outputs are stored. The fingerprint is kept only briefly, long enough to allow comparison with the next request. It is scoped to your organization and workspace and serves no purpose beyond that comparison.

**Zero data retention.** Eligibility for zero data retention (ZDR) is *qualified*, and restrictions apply to Covered Models.